**Q: We set the download restriction in the Enterprise Admin Console. Does it always win on the device?**

Not in every case. The console's value for Claude Desktop's `remoteFileDownloads`, the key that limits file downloads from SSH hosts and WSL Code sessions, applies unless the device has a profile or policy that meets two conditions: it contains only app-behavior keys, and `remoteFileDownloads` is one of them. Such a profile takes precedence over the console. An inference provider or bootstrap key isn't an app-behavior key, so a profile holding one doesn't qualify.

Watch Windows devices in particular. With no machine policy in `HKLM`, a per-user policy in `HKCU` counts as this kind of overriding policy. The key needs Claude Desktop 5.1231.0 or later.